Where a memory store keeps its memories is fixed at creation in Claude Managed Agents for Amazon Bedrock (beta). Once a store exists, that setting is never changed, even though the Memory Stores API has an update endpoint for stores (`POST /anthropic/v1/memory_stores/{memory_store_id}`). The setting is called the store's backend, and its type in the API is `BetaManagedAgentsMemoryStoreBackend`.